A first-grade teacher is blocking out her afternoon and needs to know how a science lesson for six-year-olds will be divided, and how long each part runs.

The science reference of `k12-lesson-plan-creation`, a skill in Anthropic's anthropics/k12-teacher-skills repository, gives the K–2 grade band a structure of five phases under the heading "Concrete Phenomena, Teacher-Facilitated Sensemaking". In order, they are:

1. Launch Phenomenon, 5–10 min
2. Investigation, 15–20 min
3. Sensemaking Discussion, 10 min
4. Model/Representation, 5–10 min
5. Exit Ticket, 3–5 min

The hands-on Investigation is the longest phase, and it comes before the discussion and the drawn model because K–2 students collect data before the phenomenon is explained. Claude determines the band from the grade level and applies this structure before drafting.